**How to move a memory-backed agent from Claude Platform on AWS to Amazon Bedrock**

Two AWS routes lead to Claude Managed Agents, and they treat memory stores differently. A memory store holds information that an agent carries from one session to the next, such as user preferences or project conventions. The feature is in beta on both platforms. These steps cover what changes in a move from Claude Platform on AWS to Amazon Bedrock.

1. **Find the memory store calls.** On Claude Platform on AWS they carry the `agent-memory-2026-07-22` beta header, the same value used on the Claude API and on Claude Models on Google Cloud (Anthropic managed).

2. **Swap the header.** Amazon Bedrock is the one platform where memory store requests take `managed-agents-2026-04-01`. Remove `agent-memory-2026-07-22` from those calls and don't send it to Bedrock.

3. **Keep the two configurations apart during the transition.** If the old deployment stays live, resist the shortcut of sending both values everywhere. Claude Platform on AWS answers a memory store call that carries `managed-agents-2026-04-01` along with `agent-memory-2026-07-22` with a 400 error.

4. **Review how the agent reaches its memories.** A Bedrock agent uses memory tools that the service runs. The store is not a directory mounted in the sandbox there, so prompts or scripts that expect such a directory need rewriting.

5. **Set up access on Bedrock.** Follow AWS's documentation for this step.

A team moving in the opposite direction, toward Claude Platform on AWS, has one more thing to check first. Sessions on self-hosted environments can't attach memory stores on Claude Platform on AWS.